# Questions and Answers: Identity and Secrets for MCP Tunnels

**Who can use MCP tunnels on Claude Platform?**
The feature is in research preview, and access must be requested at claude.com/form/mcp-tunnels. Claude Enterprise follows separate procedures for tracking expiry dates, responding to a compromised tunnel and removing a tunnel, so the answers below apply to Claude Platform.

**The tunnel is already encrypted. Is anything left to configure?**
Yes. Outbound-only connectivity, end-to-end encryption and IP validation are strong defaults of the architecture. How secure the deployed tunnel stack ends up still depends on the way you configure and run it.

**Why add OAuth when the tunnel authenticates its transport?**
Each upstream MCP server, meaning an MCP server behind the tunnel, should require OAuth as the MCP authorization spec describes it. OAuth is defense in depth: a second layer on top of the tunnel's transport authentication. It also makes user-level authorization possible at the data layer.

**What does single sign-on have to do with a tunnel?**
The Claude Console is where tunnels, federation rules and service accounts are managed. With SSO enabled for your organization, your identity provider's session controls apply to the admins who are able to change those objects.

**How often should credentials change?**
Put the server certificate and the tunnel token on a regular rotation schedule. If you suspect a compromise, rotate them immediately instead of waiting for the next scheduled date.

**How should stored credentials be handled between rotations?**
Private keys and tunnel tokens should be protected at rest with the secrets-management practices your organization already applies.